A user reviewing a proposed change to a Claude-powered app during eval hill-climbing should be able to open the exact rep (one repeated run of a case) behind each claim with one click. This link does that, and it is given only when `report.html` was built by the full viewer:

```
report.html#tab=transcript&ex=<case_id>&cmp=<vN>&rrep=<k>
```

With or without the link, the relevant lines are quoted word for word and the path `<vN>/traces/<case_id>_rep<k>.json` is appended. The analyzer subagent, which writes the proposal, supplies these for every trace it cites.